**Claude API in Go: should 404 and 429 share a retry loop?**

*My Go code retries any `*anthropic.Error` a few times. Logs show mostly `StatusCode` 404 and 429. Is one retry policy fine for both?*

Split them, because the two statuses mean different things. On the Go SDK's `*anthropic.Error`, a `StatusCode` of 404 points to a bad model ID or resource. It isn't retryable, so check the model ID and the resource you requested.

A `StatusCode` of 429 is the case for backing off and retrying: wait, then send the request again. One exception applies, since a Claude API 429 caused by a monthly spend cap is not retryable. Give 404 and 429 their own `case` in a `switch apierr.StatusCode` block, where `apierr` is your unwrapped `*anthropic.Error`.